**I've run sales pipelines for years, and switching tabs is what slows me down. My understanding is that with Lightfield added to Claude, I can follow my deals and filter records right in the chat. Have I got that right?**

Yes. According to its listing in the Claude marketplace, the plugin for the Lightfield CRM lets you track deals through your pipeline without leaving the conversation. The same goes for looking up records and managing your workspace. Filtering isn't limited to a preset handful of fields either: the listing says you can filter by any field. You make these requests to Claude in natural language.